Version 3.8+ of MLflow is the stated requirement for a plugin that lets developers instrument, trace, evaluate and improve their AI agents directly from Claude Code. The work runs on MLflow's platform for observability and evaluation, which is open source. In the Claude marketplace, the plugin that offers this under the 3.8+ requirement is listed as MLflow Skills.